CC BY-NC-SA 4.0 is the license that applies to Claude Academy's AI fluency course for creative professionals. Its copyright notice is dated 2025 and lists three holders: Anthropic, Joseph Feller, and Rick Dakan. The course released on these terms is titled "AI Fluency for creative work".